At a museum, the digital projects coordinator has collected requests from curators, educators and front-desk staff for a new audio-guide app. Everyone considers their own request important, and she needs labels that say plainly what makes the launch.

One option comes from the write-spec skill in Anthropic's product-management plugin, which defines the MoSCoW framework for categorizing requirements. It has four categories. **Must have** items are non-negotiable, since the feature is not viable without them. **Should have** items are important but not critical for launch, and they are high-priority fast follows. **Could have** items are desirable if time permits and will not delay delivery if cut. **Won't have (this time)** items are explicitly out of scope, though they may be revisited in future versions.

She might mark audio playback as Must have and a souvenir-shop tie-in as Won't have (this time).